Lena runs the Java backend of a software vendor's Claude integration. Some message requests are refused for reasons tied to spending or billing, and her code files them all under a generic failure, which leaves the accounts team guessing.

Version 3.10.0 of the Anthropic Java SDK (2026-11-17) added names for these cases. It introduced the `contract_spend_limit_reached` error code on messages, the `user_profile_billing_not_authorized` error code, and error codes for linked billing refusals. Lena upgrades to 3.10.0 or later, reads the code with `errorCode()` on `AnthropicServiceException` (a method added in 3.5.0), and gives the billing-related codes their own handling.

That release also added support for the `billing_policy` request parameter. The support arrived in beta, so any request of hers that sets the parameter depends on a beta feature.